Memory on self-hosted environments may not be enabled for an organization that uses Claude Managed Agents. In that case, the per-session `secret` doesn't reach the SDK worker (`EnvironmentWorker` in Python, TypeScript or Go), and the work item for a session with memory stores fails. An unforwarded `ANTHROPIC_WORK_SECRET` produces the same failure, so an in-process worker (poll and run in one process) is the case to look at. Contacting support is the remedy when even that worker logs `the work item carried no sessions token`.